**Getting a `400` from Claude Opus 4.1 on Amazon Bedrock since we added `user_profile_id`. Our other models are fine. Why?**

Claude Opus 4.1 is the one exception on Amazon Bedrock. Every other model there accepts a user profile ID, the value that attributes a request to an end customer, but a Claude Opus 4.1 request that carries the ID can fail with a `400`.

Remove `user_profile_id` from requests to Claude Opus 4.1 and keep it for the rest. If one code path serves several models, add the field only when the model isn't Claude Opus 4.1. Those requests then run without the ID, which means they aren't attributed to an end customer.